**Choosing a Skill in the MakeBox for GoHighLevel Plugin**

MakeBox for GoHighLevel, a Claude marketplace plugin for the GoHighLevel CRM (customer relationship management system), divides its work among named skills. This guide matches five of them to the kind of task at hand, following the plugin's own descriptions.

| Task | Skill | Scope stated for it |
|---|---|---|
| Setting up or using the MakeBox GoHighLevel MCP connection | `makebox-ghl` | Identifies the selected location, subscription and relevant CRM task before live tools are used |
| Looking at agency-level resources or changing locations | `makebox-ghl-agency` | Authorized resources and permitted locations |
| Checking AI agents or knowledge-base resources | `makebox-ghl-ai-agents` | An authorized location |
| Going over calendars, appointments, sales opportunities or pipelines | `makebox-ghl-calendar-sales` | An authorized location |
| Going over products, invoices, payments or commerce information | `makebox-ghl-commerce-finance` | An authorized workspace |

If the connection has not been set up, or the location, subscription and task have not been identified, `makebox-ghl` is the skill that fits, because it covers those steps ahead of live tool use.

If the question sits above a single location, or the work needs to move from one location to another, `makebox-ghl-agency` applies. It inspects authorized agency-level resources and switches only among the locations that are permitted.

If the question concerns one subject area, the subject decides. Scheduling and the sales pipeline belong to `makebox-ghl-calendar-sales`. Invoices, payments and products belong to `makebox-ghl-commerce-finance`. The GoHighLevel AI agents that are available, along with knowledge-base resources, are inspected by `makebox-ghl-ai-agents`.